**`claude mcp add --web` and a listing your organization hasn't added**

`claude mcp add --web` on a Team or Enterprise plan (Claude Code v2.1.332 or later) may match a verified directory listing that your organization hasn't added as a connector. In that case claude.ai shows a **Request** button or a note on who can add it. If you can add connectors, add and connect it from the listing. Otherwise click **Request** or ask an Owner. Pressing Enter while the command is still waiting ends it with `claude.ai doesn't list`. Run the command again after your organization has added the connector.